Findings vanish from a recruiting tool that searches job boards. It sent Claude an interim list of matches, dropped a response that `max_tokens` cut off during a tool call, and then overwrote the interim block with newer matches.

The tool uses async tools on the Claude Messages API, where a progress update is a later `tool_result` with `status: "running"` that carries partial output. After a left-out response, the update still sits in the last `user` message, which can hold one result per call. The replacement must contain the output of both and the `status` of the new result, running or final. Otherwise, the update's output is lost.

```json
{
  "type": "tool_result",
  "tool_use_id": "toolu_02",
  "status": "running",
  "content": "So far, board A: 6 matches. Board B: 9 matches."
}
```

"So far" can remain even when the new result is final, because the API tells Claude a late result's `status`.